**Opening files that Claude found in a search (VS Code)**

*When Claude Code searches my project in the VS Code panel, can I click through to the matches? And what's the number on the row counting?*

In the extension's new look you can. Claude Code 2.1.336 (December 3, 2026) improved the rows that the VS Code extension shows for the Grep and Glob tools, which are the search tools behind those results. Files that a search found appear under the row as links, and the links open the files.

The same release dealt with your second question: the counts on Grep and Glob rows were changed to say what they count. Both improvements were made for the new look of the extension, so that is where to expect them.